**Telling the agent when to open a reference file**

An agent can load a skill's reference material at the moment it is needed if the skill names the trigger. In Agent Skills, "Read `references/api-errors.md` if the API returns a non-200 status code" ties a specific file to a specific condition, while "see references/ for details" gives the agent no cue about timing and is less useful. Stating the condition for each file lets context arrive on demand instead of all at the start, which is how the mechanism called progressive disclosure is designed to work.